**No server-side record of a refusal's credit**

An engineer building an admin panel for Claude refusals might plan a button that inspects an issued retry credit and another that cancels it. Neither can be built, because the Claude API offers no endpoint for reading or revoking the token. Outside message threads, the API keeps no stored information about it. A cost preview has its own catch: token counting rejects the field, so it has to be stripped from the body first. The field in question is `fallback_credit_token`, from the fallback credit beta.